# Glossary: terms for offering zero data retention to end customers of Claude

**Zero data retention (ZDR).** One of the two data retention treatments an end customer's requests can receive, the other being standard retention. Offering it is not open to every company, and it is available only on certain Claude models.

**End customer.** A customer of the company that offers a product built on Claude. The company runs that customer's requests on Claude.

**Models that require data retention.** The Claude models that make this offer relevant. A company offers ZDR to eligible end customers when it runs their requests on these models.

**Promptable offering.** The kind of offering in which a company has two duties before it offers ZDR: it accepts the terms, and it checks which end customers are eligible. When the people using a product can't direct or prompt the model, the company's first task is to check whether it needs the terms.

**Eligible end customer.** A business customer that may be offered ZDR on the models the company's terms cover. Eligibility is not universal, so some end customers will fall outside it.

**Internal use.** The only part of an end customer's traffic that can get ZDR when that end customer also serves Claude to customers of its own.

**Standard retention.** What applies to requests from end customers who aren't eligible.

**The two groups.** The division of requests to the covered models into eligible traffic with ZDR and remaining traffic with standard retention. On Claude Platform, where ZDR applies to a workspace, one workspace per group is a way to keep them apart.